Two cost estimates for the same language-learning app differ by a tenth, and the founder wants to know why. Both assume the same Claude model and traffic on Claude in Amazon Bedrock (`bedrock-mantle`), but one pins requests to a single AWS region.

The gap comes from the endpoint type. Amazon Bedrock offers two. A global endpoint routes dynamically over all available regions to maximize availability and adds no pricing premium. A regional endpoint resolves to the one AWS region you specify, exists for data-residency requirements, and costs 10 percent more than global.

The app has no need to stay in one region, so the global endpoint fits and the lower estimate applies. The founder should confirm that the chosen model has a global endpoint; Claude Sonnet 5 and Claude Haiku 4.5 are among those that do.